Getting to the daily crash and hang timeline on a Windows machine takes one keyboard shortcut and one short command. An admin who wants to confirm that Office crashed or stopped responding while Claude for M365 was in use opens Reliability Monitor this way: press Windows+R, then run the following.

```text
perfmon /rel
```

The `/rel` option is the part that makes `perfmon` start Reliability Monitor.